**Revealing tooltips and dropdown menus in the claude-quickstarts browser demo**

Tooltips, dropdown menus and hover states can be brought up by placing the cursor over part of a page, with no click involved. Since 12/19/25, the browser tool in Anthropic's browser-use-demo quickstart (anthropics/claude-quickstarts) has had a way to do this. It relies on the Playwright call `mouse.move()` to reposition the pointer. The action is defined in `browser_use_demo/tools/browser.py` under the name `hover`.